Stability boundaries are the points in a Claude API prompt where steadier content gives way to content that changes more often, and they are where `cache_control` breakpoints go. Placement comes after confirming that the rendered order matches the stability order, with stable content first. The prompt-caching workflow then closes with an audit for silent invalidators, things in the prompt-building code that alter the prefix and break cache reuse unnoticed.